**`thread` in code channels, shared channels and whole organizations**

`{"type": "thread"}` sets a Claude Tag channel to get a session in a thread under new top-level messages from workspace members. Some channels never offer it. One kind is the code channel, a channel that was started from another channel, its parent. Another is any channel shared with another organization or across workspaces. Beyond those channel-level exclusions, `thread` might not be available to an organization at all. These limits apply to the Claude Tag API, which is in beta and open to Claude Enterprise organizations only.